Writing today's date or a current version number into a tool description looks harmless, because the tool list still has the same names. On the Claude API, however, the preserved-thinking prefix check notices changed description or schema text when `thinking` blocks are replayed, and refreshed tokens or live listings have the same effect. The cure is to save the definitions from the first send and resend those unchanged. In `prefix_diff.py` this appears as `tools: X description changed at char N`, under the pattern `tool_schema_changed` and kind `tools_changed`.